**Anthropic commercial products and model training**

Anthropic's commercial products, such as Claude for Work and the Anthropic API, come with this rule on training: Anthropic does not use a customer's Inputs (what is submitted to Claude) or Outputs (what Claude returns) to train its models. Two exceptions apply. The first is when the customer explicitly reports materials to Anthropic. The second is when the customer has otherwise opted in to training, for example through the Development Partner Program.